A cron job at an expense-tracking startup deletes receipt images a week after they are uploaded for Claude to read. It fails now and then, leftovers accumulate, and checking on a handful of specific receipts means scanning the whole list.

The Files API on the Claude API handles both needs. From August 19, 2026, requests sent without the `files-api-2025-04-14` beta header used the current response format. That format supports file expiration: set `expires_in_seconds` when uploading a file, and the file object reports `expires_at`. Listing files gained `page` and `next_page` pagination plus an `ids[]` filter, which narrows the list to particular file IDs.

The startup sets the expiry at upload, retires the cron job for new files, and looks up receipts with `ids[]`. The header has to go first, since `/v1/files` requests that still sent it kept returning the previous response format.